**Priority Tier, fast mode: same thing, right?**

*Someone told me the 5.2 models "don't do Priority Tier," so I crossed fast mode off my plan as well. Was that correct?*

Only the first half. They are separate features with different support. Priority Tier isn't supported for Claude Fable 5.2 or for Claude Mythos 5.2, so leave it out of your plan for both models.

Fast mode can go back on the list: both models support it in Messages API requests. Platform availability for fast mode is listed per model, so confirm that your platform is included for the model you pick. Claude Managed Agents is handled differently. When you move an agent to either 5.2 model, remove `speed: "fast"` if the agent's `model` object sets it.